**Q: Does Anthropic's lesson-planning skill for teachers handle science any differently, or is it one generic set of instructions?**

It has science-specific guidance. `k12-lesson-plan-creation`, one of four agent skills in Anthropic's GitHub repository anthropics/k12-teacher-skills, builds classroom-ready, standards-aligned lesson plans. When the subject of the requested lesson is science, the skill loads a reference file, `references/science.md`, titled "Science — lesson pedagogy". Its full path in the repository is `plugin/skills/k12-lesson-plan-creation/references/science.md`. The file covers what Claude should work out before asking the teacher questions, how to ground the lesson in standards, and how to build the lesson by curriculum and grade band. The repository holds the skills included with Claude for Teachers.